User events in Claude Managed Agents (beta) come in six types. `user.message` carries text, image, or document content. `user.interrupt` stops the agent while it runs. `user.custom_tool_result` answers a custom tool call, and `user.tool_confirmation` approves or denies a tool call. `user.define_outcome` sets an outcome for the agent to work toward. `user.tool_result` applies only to sessions with `self_hosted` environments. None of them may include a `{"type": "redacted"}` block: the API rejects such an event with a 400 error.